`high` is the top effort level that Claude Opus 5, Claude Sonnet 5.5 and Claude Haiku 5.5 accept while thinking is off. The level is set in `output_config.effort`. The levels `xhigh` and `max` are refused in that combination, and the Claude API returns a 400 `invalid_request_error`. A Claude Opus 5 or Claude Haiku 5.5 request at the ceiling includes these fields:

```json
{
  "thinking": {"type": "disabled"},
  "output_config": {"effort": "high"}
}
```

Claude Sonnet 5.5 uses `"between_tools"` as the type and has the same ceiling.